# Decision Guide: Plugin, Version or Marketplace Call in the Anthropic Go SDK

The Anthropic Go SDK splits plugin work between `client.Organization.Plugins` and `client.Organization.PluginMarketplaces`. Find the need below to pick the method. Each takes `ctx` first.

**The plugin does not exist yet.** Use `Plugins.New` with `anthropic.OrganizationPluginNewParams`. It posts to /v1/organizations/plugins and returns `*anthropic.Plugin`.

**An existing plugin needs changing.** `Plugins.Update` takes the plugin ID and `anthropic.OrganizationPluginUpdateParams`, posts to /v1/organizations/plugins/{plugin_id}, and also returns `*anthropic.Plugin`.

**A plugin needs another version.** Choose `Plugins.Versions.New`, passing the plugin ID and `anthropic.OrganizationPluginVersionNewParams`. The request is POST /v1/organizations/plugins/{plugin_id}/versions and the result is `*anthropic.PluginVersion`. To see the versions, `Versions.List` sends GET to the same path with `anthropic.OrganizationPluginVersionListParams` and returns `*pagination.PageCursor[anthropic.PluginVersion]`.

**You want to read or change a plugin marketplace.** `PluginMarketplaces.Get` (GET, `anthropic.OrganizationPluginMarketplaceGetParams`) and `PluginMarketplaces.Update` (POST, `anthropic.OrganizationPluginMarketplaceUpdateParams`) both take a `marketplaceID`, use /v1/organizations/plugin_marketplaces/{marketplace_id}, and return `*anthropic.PluginMarketplace`. Without an ID, call `List` with `anthropic.OrganizationPluginMarketplaceListParams`, which gets `*pagination.PageCursor[anthropic.PluginMarketplace]` from /v1/organizations/plugin_marketplaces.

**You want a marketplace validated.** Two methods cover this, one for an archive and one for a repository:

- `ValidateArchive` takes `anthropic.OrganizationPluginMarketplaceValidateArchiveParams` and posts to /v1/organizations/plugin_marketplaces/validate_archive.
- `ValidateRepository` takes `anthropic.OrganizationPluginMarketplaceValidateRepositoryParams` and posts to /v1/organizations/plugin_marketplaces/validate_repository.

Neither has a marketplace ID argument, and the result in both cases is `*anthropic.PluginMarketplaceValidationReport`.